**I asked for a read scope, but the token Claude Tag obtained could write. How?**

*We use the JWT bearer type, and I set both `scope` and `subject`.*

Your service may not read the scope from the place where Claude Tag puts it. In the Claude Tag API (beta, Claude Enterprise organizations only), an `oauth2_jwt_bearer` credential has two optional claim fields: `subject` sets the `sub` claim of the JSON Web Token (JWT), and `scope` sets its `scope` claim. Claude Tag sends `scope` in the JWT and nowhere else. If the service doesn't read it there, the access token can have more access than you requested, or less. Check how your provider handles that claim, and limit the secret at the service too.